Going file by file through a forked coding agent, a site reliability engineer named Okoro reached the workflow that polls GitHub issues. He wanted to know whether it had a known defect and whether any work was left for him.

LEARNINGS.md in Anthropic's archived riv2025-long-horizon-coding-agent-demo repository records one defect in `issue-poller.yml`: the `check-session-health` job was missing `role-to-assume`. According to that document, the gap was identified and fixed in the course of deploying the project, and it is cross-referenced there as runtime issue #16.

After that fix, the audit found no remaining hardcoded values that need changing in the workflow. This sets it apart from files such as `deploy-preview.yml` and `deploy-infrastructure.yml`, where the region `us-east-1` was marked must-fix. Okoro still has to supply the repository variables it uses, including `AUTHORIZED_APPROVERS`.